**Where among the AWS and Azure-hosted services can Claude Opus 5.6 pause a 20,000-word guide and finish it in a second request?**

Of those services, Claude Platform on AWS is the one. The capability is called Resumable Messages, a beta on the Messages API that returns a resumption token when a long turn pauses. Claude Opus 5.6 is listed for it on Claude Platform on AWS. It's absent from the lists for Amazon Bedrock, Amazon Bedrock (bedrock-runtime) and Microsoft Foundry (hosted on Azure). Those three list Claude Opus 5.5, Claude Opus 5 and Claude Opus 4.8. The Bedrock offerings exclude AWS GovCloud, and bedrock-runtime supports InvokeModel only.